Before approving a teammate's Claude Code plugin, an operations engineer named Dalia wants to know about the helper program it launches locally. Who starts it, how does it talk to Claude Code, and will it linger after she closes everything?

The helper is a stdio Model Context Protocol (MCP) server, and the plugin-dev mcp-integration reference, `server-types.md`, describes its lifecycle in four steps. At startup, Claude Code spawns the process using the `command` and `args` from the configuration. The two sides then exchange JSON-RPC messages over standard input and standard output (stdin/stdout). The process keeps running for the entire Claude Code session. At shutdown, when Claude Code exits, the process is terminated. So Dalia should expect the program to stay alive throughout a session and to end when Claude Code does.